**Questions and answers: Fiona Fung on agentic coding as an org-wide default**

**Which Code with Claude session deals with agentic coding at the level of a whole organization?**
That is "Running an AI-native engineering org." It concerns the stage at which agentic coding (coding work carried out by an AI agent) has gone from an individual tool to an org-wide default.

**Who presents it?**
Fiona Fung presents it. She is Leader for Engineering and Product for Claude Code and Cowork.

**Does the session treat the tool as the main challenge?**
No. Its premise is that once agentic coding is the default for the whole organization, the organization's processes are the hard part and the tool is not.

**Whose experience does Fung describe?**
She describes Anthropic's. Her account follows how the bottlenecks changed inside the company.

**Which bottlenecks are named?**
Three are listed for the session: review, ownership and hiring.

**Does the talk stop at identifying the bottlenecks?**
It goes further. Fung also walks through the norms that her organization rewrote in order to keep shipping.

**How do the premise and the content fit together?**
The premise says that processes, not tooling, become the difficulty at organizational scale. The content matches that focus: Fung's topics are the shifting bottlenecks in review, ownership and hiring at Anthropic and the rewritten norms.